Before the main content begins, an Anthropic Cookbook tells readers which technical skills they need, which Python version and API keys to have (with links), and what optional background helps. It then walks through setup step by step, explaining each step. Installs are silenced like this:

```python
%%capture
pip install <packages>
```

Setup also calls `dotenv.load_dotenv()` in place of `os.environ` and puts a `MODEL` constant at the top. The cookbook-audit skill in the anthropics/claude-cookbooks repository requires all of this under Prerequisites & Setup.